# Decision guide: choosing a cloud platform client in the Anthropic Python SDK

The Anthropic Python SDK has six client classes for reaching Claude through cloud platforms. All six ship in the base `anthropic` package, and each is imported with `from anthropic import` followed by the class name. The platform determines the class and the extra dependencies.

**On Amazon Bedrock, decide by endpoint.** The `bedrock-mantle` endpoint calls for `AnthropicBedrockMantle`. The `InvokeModel` API on the `bedrock-runtime` endpoint calls for `AnthropicBedrock`. Either way, the install command is `pip install "anthropic[bedrock]"`.

**On Claude Platform on AWS, use `AnthropicAWS`.** It has its own extra, `pip install "anthropic[aws]"`, distinct from the Bedrock one. This client is in beta. Give it a workspace ID through the `workspace_id` constructor argument or through the `ANTHROPIC_AWS_WORKSPACE_ID` environment variable.

**On Google Cloud, decide by who manages the offering.** Claude Models on Google Cloud (Google managed) pairs with `AnthropicVertex` and `pip install "anthropic[vertex]"`. Claude Models on Google Cloud (Anthropic managed) pairs with the beta client `AnthropicGoogleCloud` and `pip install "anthropic[google_cloud]"`.

**On Microsoft Foundry, use `AnthropicFoundry`.** It is the single platform client with no extra dependencies, so `pip install anthropic` is sufficient.

For example, a team calling `InvokeModel` on `bedrock-runtime` installs the `bedrock` extra and writes:

```python
from anthropic import AnthropicBedrock
```

A team on Claude Platform on AWS installs the `aws` extra and writes:

```python
from anthropic import AnthropicAWS
```